**Keeping the model, retiring the fixed budget**

You can stop using a fixed thinking budget on Claude Sonnet 4.6 without touching the model ID, the output limit or the conversation. A call in the Anthropic Python SDK that used to pass `thinking={"type": "enabled", "budget_tokens": 10000}`, which is extended thinking, ends up in this form:

```python
client = anthropic.Anthropic()

response = client.messages.create(
    model="claude-sonnet-4-6",
    max_tokens=16000,
    thinking={"type": "adaptive"},
    output_config={"effort": "high"},
    messages=[{"role": "user", "content": prompt}],
)
```

Only the `thinking` value and the added `output_config` argument differ from the earlier version. The resulting mode is called adaptive thinking.